Sign in with Claude launched in beta on December 16, 2026 with support from these plugin makers: Airtable, Apollo, Clerk, Consensus, Descript, Evernote, Harvest, HyperFrames, Lucid, monday.com, Netlify, Runway, Sentry, Supabase, Supermetrics, Vercel, vidIQ, Webflow, Wix, WordPress.com, Zapier and Zoho. Users could sign in to those plugins with their Claude account from that date. Anthropic announced HubSpot and Plaud as coming soon.